A director planning next year's security staffing wants to know how much ground one analyst can cover with an AI model, and which jobs would still fall to her people.

Brad Medairy, President of National Cybersecurity at Booz Allen, gave figures in Anthropic's article of October 6, 2026. Booz Allen used Claude Mythos Preview through Project Glasswing, Anthropic's limited access program for critical infrastructure defenders. "One analyst reviewed eight production systems across 138 repositories in twelve days," Medairy said. Without Mythos, he said, a portfolio review at that scale would have taken Booz Allen several months with a larger team.

Medairy attached a caution. Mythos can create a large candidate set quickly, but teams still need to validate findings, deduplicate systemic patterns and route issues to the right owners. For Booz Allen, this points to reviews in which operators keep the judgment calls.